"Found without a corresponding `web_fetch_tool_result` block" is the key phrase of a 400 `invalid_request_error` in the Claude API. It appears in turns where Claude directly called the `web_fetch` server tool alongside a client tool and the follow-up user message had text or another block after its `tool_result` blocks. The trailing block ends the assistant turn, so the server call is left unresolved. Removing everything but the `tool_result` blocks avoids the error.

```text
`web_fetch` tool use with id `srvtoolu_01HxbWnMRmbWyMfUtJKC45rA` was found without a corresponding `web_fetch_tool_result` block
```